**I assumed listing External Storage was a regular stable endpoint in the Claude API. Is it? And which version headers go with it?**

It is a beta endpoint. List External Storage (`GET /v1/organizations/external_storage`) belongs to the beta part of the Claude API, and the example requests for it send two headers that identify the beta and the API version:

```
anthropic-beta: efs-2026-10-01
anthropic-version: 2026-10-21
```

Both the example for `api.anthropic.com` and the example for Claude Platform on AWS use these same two values. The `anthropic-version` header is marked optional for this endpoint, while `anthropic-beta` carries no such marking, so send `anthropic-beta: efs-2026-10-01` with your request.